Packing for his talk at Anthropic's San Francisco conference, a university lecturer finds the usual things in his bag: a slide clicker with a built-in red beam, a keychain pepper spray and a bottle of wine meant as a gift. The prohibited items list in the Code with Claude Code of Conduct covers all three. It bans laser pointers and laser-equipped devices; stun guns, Tasers, mace, pepper spray or similar devices; and alcohol not purchased or served by the venue. While checking the rest of his luggage, he can use the related entries. Weapons of any kind are prohibited, including replicas, along with firearms or any device designed to launch a projectile. Explosives, fireworks or hazardous materials, illegal substances or drug-related items, and aerosol containers such as spray paint or air horns are on the list as well.